Five configuration keys of the Claude Code Discord plugin can be changed from the assistant session: `mentionPatterns`, `chunkMode`, `textChunkLimit`, `replyToMode` and `ackReaction`. Each is assigned with `/discord:access set <key> <value>`. Checking who currently has access takes a shorter command. For a printout of enabled channels, pairings still pending, the allowlist and the active policy, type `/discord:access` with nothing after it.